A subtitle-editing company reaches Claude through Amazon Bedrock, Claude Models on Google Cloud (Google managed) and Microsoft Foundry. Its operations engineer has sorted clients into those eligible for zero data retention (ZDR) and those who aren't, and needs to know what to create and whom to tell.

For the models that the Platform Zero Data Retention terms cover, each platform has its own boundary:

| Platform | One per group | Send to the Anthropic account team |
| --- | --- | --- |
| Amazon Bedrock | AWS account | Each group's account IDs |
| Claude Models on Google Cloud (Google managed) | Google Cloud project | Each group's project numbers, saying which group each serves |
| Microsoft Foundry | Azure subscription | Each group's subscription IDs |

Microsoft Foundry adds one condition: eligible end customers (the client companies) go in a subscription that has Legacy ZDR.